**My agent marks paused work as complete**

*Hey folks. My TypeScript agent on the Claude API closes a task whenever `stop_reason` isn't `tool_use`. Lately some closed tasks show `pause_turn` in the logs. I'd figured that was just another way of saying finished?*

It isn't. `pause_turn` is a `stop_reason` value that shows up in agentic flows, and it means the model paused and can be resumed. The value that tells you Claude finished its response naturally is `end_turn`. It's also distinct from `tool_use`, where Claude wants your application to execute a tool and continue.

Give the pause its own branch so that the task stays open:

```typescript
if (response.stop_reason === "pause_turn") {
  // paused: resume instead of closing the task
}
```